# Three Smart Summary Handlers That Expect an Answer

Smart Summary is the Zoom AI Companion feature that writes AI-generated meeting summaries. In the Zoom Meeting SDK for Windows, three of its callbacks hand the app an object through which it responds. They look alike but use different methods.

| Callback | Handler type | Information offered | Response |
|---|---|---|---|
| `onSmartSummaryEnableRequestReceived` | `IMeetingApproveEnableSmartSummaryHandler*` | `GetSenderUserID()` | `ContinueApprove()` |
| `onSmartSummaryStartRequestReceived` | `IMeetingApproveStartSmartSummaryHandler*` | `GetSenderUserID()` | `Approve()` or `Decline()` |
| `onSmartSummaryEnableActionCallback` | `IMeetingEnableSmartSummaryActionHandler*` | `GetTipTitle()`, `GetTipString()` | `Confirm()` or `Cancel()` |

The first two rows concern requests from another user. The host or cohost receives the enable request when someone asks for Smart Summary to be enabled, and approves it with `ContinueApprove()`. The start request arrives when someone asks to start the summary, and its handler offers a pair of answers, `Approve()` and `Decline()`. Both handlers identify the requester through `GetSenderUserID()`, which the Zoom plugin example in Anthropic's knowledge-work-plugins repository stores in an `unsigned int`.

The third row is a confirmation dialog for enabling the feature. Instead of a user ID, it provides a tip title and tip text, which the app shows in its UI before confirming or cancelling.

A declined start surfaces in a callback that carries no handler at all. `onFailedToStartSmartSummary(bool bTimeout)` reports that Smart Summary failed to start. A false `bTimeout` means the host or cohost declined the request, and a true value means the request timed out.